A product designer building an automation dashboard wants a picker that shows everything a connected MCP server can be watched for. So far the options are typed into a config file by hand and go stale.

The MCP Events extension supplies this catalog through `events/list` (SEP-3415, created 2026-10-05, for protocol revision `2026-07-28` and later). The result carries `resultType: "complete"` and an `events` array. Each entry has `name`, `description`, `delivery`, `inputSchema`, `payloadSchema` (the JSON Schema for `data` in delivered events) and an optional `_meta`.

Long lists are paginated. When more pages are available the result includes `nextCursor`, with the same semantics as `tools/list`, and the client passes it back in the optional param:

```jsonc
{ "cursor": "..." }
```

The dashboard should call it only on servers that advertised `io.modelcontextprotocol/events`.